An engineering manager asks a narrow question every Monday: how much did Claude Sonnet 5.5 on the standard tier get used on each of the last seven days? He assumed that he needed one call per condition and a script to intersect the answers.

A single request is enough. On the `usage_report/messages` endpoint of Anthropic's Admin API, filters combine with the time parameters. The Claude Cookbook's usage and cost guide sends these Python parameters, using an Admin API key (`sk-ant-admin...`):

```python
from datetime import datetime, time, timedelta

end = datetime.combine(datetime.utcnow(), time.min)
params = {
    "starting_at": (end - timedelta(days=7)).strftime("%Y-%m-%dT%H:%M:%SZ"),
    "ending_at": end.strftime("%Y-%m-%dT%H:%M:%SZ"),
    "models[]": ["claude-sonnet-5-5"],
    "service_tiers[]": ["standard"],
    "bucket_width": "1d",
}
```

A bucket is one time slice of the report, and `"1d"` makes it a day. Both timestamps are snapped to midnight to align with bucket boundaries. In the guide's run, the 7-day range returned 7 daily buckets in the response's `data` list.